A travel planner in Go needs two abilities for Claude: the company's own fare lookup and a search of the public web. The developer defined the fare lookup as an `anthropic.ToolParam`, put it straight into the request's tool list, and found that the types do not match.

Every entry of the `Tools:` slice in the Anthropic Go SDK is an `anthropic.ToolUnionParam`, a union type with one `Of*` field per kind of tool. A custom `ToolParam` goes in `OfTool` as a pointer. An Anthropic-defined tool, meaning one whose definition Anthropic supplies, goes in the `Of*` field that matches it. With the custom tool stored in `fareTool`, the list looks like this:

```go
tools := []anthropic.ToolUnionParam{
    {OfTool: &fareTool},
    {OfWebSearchTool20260318: &anthropic.WebSearchTool20260318Param{}},
}
```

The planner then passes `Tools: tools` in `anthropic.MessageNewParams`.